**The agent refused, but the mailing was already underway**

A nonprofit's outreach agent on Claude Managed Agents starts sending a newsletter in the background. Partway through, a later request leads to a refusal and the agent halts. The developer's dashboard marks the mailing "cancelled," which may be wrong.

This session uses async tools, a beta feature on select models in which the agent writes short scripts that call its tools. What happened is a **stop**. A stop halts the agent, and it usually leaves the agent's scripts open. A script is open until the server ends it or until its code has completed with none of its calls lacking a result.

A refusal is one cause of a stop. The budget is another, and so are many errors. In each case the dashboard should not treat a halted agent as proof that the mailing script has ended.